To follow the progress of an agent in Claude Managed Agents, use session events. Looking for a display option on the agent will not help, since an agent has no `thinking` field to hold one. The option that reveals Claude's short notes between tool calls, called progress updates, is a Messages API beta: `thinking.display` with the value `"updates"`, sent along with `thinking-display-updates-2026-08-18`.